**Kapalins and the Claude Compliance API**

Kapalins uses Anthropic's Claude Compliance API to bring Claude Enterprise activity into one timeline with every other AI tool an organization uses. Each event is attributed to a user and evaluated with the same policy engine and detection rules. Kapalins then raises incidents backed by an evidence chain. The Compliance API is what lets security platforms monitor Claude activity, and a Kapalins setup guide covers the connection.